**`computer_toolset_20260801` and the 5.5 and 5.2 Claude models**

`computer_toolset_20260801` is the only computer use tool that Claude Opus 5.5 and Claude Sonnet 5.5 accept on the Claude API and Google Cloud. On Amazon Bedrock, both models still accept `computer_20251124`. Claude Sonnet 5.5 rejects `computer_20250124` on every platform. Claude Fable 5.2 and Claude Mythos 5.2 take the toolset wherever computer use is offered. They reject `computer_20251124` everywhere except Amazon Bedrock and reject `computer_20250124` everywhere.